**Briefing for Reviewers of a Device Protocol's Safety Text**

**Scope.** This briefing covers what the NIH/FDA clinical protocol template, shipped with the clinical-trial-protocol skill in Anthropic's anthropics/healthcare repository, expects in Section 8.3 on adverse events when the study intervention is a device.

**The definition gap.** According to the template, the device regulations contain no definition of a serious adverse event (SAE), and its example SAE wording comes from the drug regulations. Investigators in a device study should therefore develop a definition suited to their own study, and a reviewer can check that they have.

**A related, narrower term.** The investigators' definition could include an unanticipated adverse device effect, although an SAE is broader. The template quotes 21 CFR 812.3(s), under which the term "means any serious adverse effect on health or safety or any life-threatening problem or death caused by, or associated with, a device, if that effect, problem, or death was not previously identified in nature, severity, or degree of incidence in the investigational plan or application (including a supplementary plan or application), or any other unanticipated serious problem associated with a device that relates to the rights, safety, or welfare of subjects."

**Supporting documents.** Authors are told to review and reference the applicable information on the study intervention. The template's examples are device labeling, the IB, the package insert, literature and other descriptions of the intervention.

**People outside the enrolled group.** The safety text should be tailored when individuals other than research participants face risk. The template mentions study clinicians, pharmacists and interventionists, along with household or intimate contacts and communities.

**Mandatory reports.** Tailoring is also expected when the study population or design makes it mandatory to report certain events, with suspected child abuse and substance abuse given as examples.